Error code `-32002` was the value that the Model Context Protocol (MCP) specification recommended for resource not found when proposal SEP-2164 was written, on 2026-01-28. SEP-2164 replaced that recommendation with `-32602` (Invalid Params) in order to align the MCP specification with the JSON-RPC standard. For the transition, the proposal said that clients SHOULD treat both `-32602` and `-32002` as resource not found. SEP-2164 is Final and historical, so the current specification and its changelog state today's requirements.